Create a Message (`POST /v1/messages`) on the Claude API takes a JSON body. Anthropic's example for the beta endpoint sets four basic fields: `max_tokens` at 1024, `messages` holding one `user` turn that says "Hello, world", `model` as `claude-opus-5-5`, and `stream` as `false`. The full example goes on to add `system`, `thinking` and `tools`, which are left out here.

```json
{
  "max_tokens": 1024,
  "messages": [{"content": "Hello, world", "role": "user"}],
  "model": "claude-opus-5-5",
  "stream": false
}
```